Wrong totals occasionally show up in a flooring calculator that asks Claude Sonnet 5.6 how many boxes of tile a room needs. The app wants a bare figure for a form field, so it sends the customer's question and tacks "number only" on at the end.

Order matters for this model. When a question asks Claude Sonnet 5.6 for only a number, the instruction belongs before the question, inside the user message. Otherwise the model might miscalculate. The Claude API request puts the format instruction first:

```json
{
  "role": "user",
  "content": [
    { "type": "text", "text": "Reply with only a number." },
    { "type": "text", "text": "A room is 18 square meters and one box covers 1.5. How many boxes?" }
  ]
}
```

For this case the instruction goes in the user message, not in a mid-conversation system message.